To drop a single attachment from a project in claude.ai's new projects experience while keeping the project, a Claude Enterprise organization needs the ID that the file has now. Any export has to come beforehand, since a successful call hides the file from the Compliance API and erasure of its stored content follows. The current ID is passed to the Delete file endpoint.